**Hi! First time writing an Agent Skill. Mine handles PDFs: pulling out tables, filling forms, merging. How would you phrase the description?**

Write it in two parts. First enumerate what the Skill can do, then follow with a sentence beginning "Use when" that names the situations that should trigger it. Anthropic's example for a PDF Skill matches your case:

```yaml
description: Extract text and tables from PDF files, fill forms, merge documents. Use when working with PDF files or when the user mentions PDFs, forms, or document extraction.
```

This line goes in the YAML frontmatter of `SKILL.md`. The opening sentence tells Claude the capabilities, and the second tells it when to select the Skill.